**My manager won't sign off on spending for latency tests. Is the project dead?**

No, it continues on estimates. A timed run that measures a Claude API latency change is billed as real API usage, so without approval nothing billed should run. You can still work from unbilled material: the application's own timing logs and its code. Keep estimates from looking like measurements: seconds come only from timing, so otherwise size each change as largest, medium or small. An unmeasured change remains a proposal and can't be called a win. If your manager later approves some spend, choose the cheapest run that can answer the question, and for several runs get one budget approved to cover them all.